Researchers running an ocean-current simulation have a merge check that makes a single request to Claude Opus 4.8 and posts the reply. No later stage trims the output, so the model has to choose what to report. The prompt says "flag important problems," and the group suspects that a unit mix-up skewing a plot slipped under that word.

For single-pass review in which Claude Opus 4.8 filters its own findings, be concrete about the reporting threshold instead of relying on qualitative terms such as "important." State the consequences that count and the nits to skip:

```text
Report any bugs that could cause incorrect behavior, a test failure, or a misleading result; only omit nits like pure style or naming preferences.
```

Under this wording a unit error qualifies as a misleading result, while a poorly named loop variable may be left out.